**Q: Our containers set `AWS_DEFAULT_REGION` and nothing else. Will the Anthropic SDK client for Claude in Amazon Bedrock honor it?**

It will in every SDK except Java, as a fallback. For the `bedrock-mantle` endpoint, there are two primary ways to set the region: pass it when you create the client, or set the `AWS_REGION` environment variable. Only when you do neither do the non-Java SDKs try `AWS_DEFAULT_REGION`. The Java SDK works differently: it reads the environment only when you call `BedrockMantleBackend.fromEnv()`, which relies on the default AWS Region provider chain.

To set the region in code, pass it at construction, as in Python:

```python
from anthropic import AnthropicBedrockMantle

client = AnthropicBedrockMantle(aws_region="us-east-1")
```